**Q: Zoom OAuth 4709. Cause and fix?**

Error 4709 carries the message "Redirect URI mismatch." and concerns the `redirect_uri` value in the OAuth flow. According to the error reference in the Zoom plugin, the partner-built Claude plugin for Zoom integrations in the anthropics/knowledge-work-plugins repository, three conditions cause it: `redirect_uri` is missing, its value is null, or its value is incorrect.

The recommended fix is to verify that `redirect_uri` is entered correctly. The plugin's quick-reference table adds what to compare it against: the value should match the app configuration. In practice that means confirming that a value is sent, then checking it against the one configured for the app.